A developer building a transcript viewer for a game-writing tool labeled every "received" message as a reply from a helper to the lead agent. On a helper's own page, the lead's instructions now show up as if the helper had written them.

Claude Managed Agents (beta) names message events from the viewpoint of the stream you're reading. Each agent in a multiagent session has a session thread with its own stream. `agent.thread_message_received` means a message came into this thread from another one, and `agent.thread_message_sent` means this thread sent a message out.

Take the primary thread's agent delegating a quest outline to a dialogue subagent. On the primary stream, `/v1/sessions/{session_id}/events/stream`, that is an `agent.thread_message_sent`. On the child's own stream the task arrives as `agent.thread_message_received`. The viewer should therefore decide its labels from two things together: the event type and which thread's stream carried it.